The engineer behind a storm-alert service has a long-standing workaround. His key tracker treats an empty workspace value as "Default Workspace or every workspace" and asks a colleague to sort those keys by hand.

That ambiguity belongs to API version `2023-06-01` of the Admin API, Anthropic's organization management API. There, an API key's `workspace_id` is `null` both for a key in the Default Workspace and for an all-workspaces key.

Version `2026-10-21` changes the list, retrieve and update responses under `/v1/organizations/api_keys`. They return `scope` in place of `workspace_id`, and the values differ along with the name. `scope.workspace_id` holds the real ID of the key's workspace, the Default Workspace included. An all-workspaces key has `scope: {"type": "organization"}` and no `workspace_id`. The manual sorting can go, but a plain rename is not enough: the tracker's `null` check must be rewritten, and no error flags the missing old field.